Tomás, a freelance web developer, hand-edited `~/.claude.json` late at night and left it unreadable. Claude Code complained at the next launch. Before touching anything, he wanted the damaged contents preserved so he could salvage what he had typed.

Claude Code already does that for him. When `~/.claude.json` can't be parsed, it reports a Configuration error and copies the broken file into a backups folder under this name:

```text
~/.claude/backups/.claude.json.corrupted.<timestamp>
```

The `<timestamp>` part is filled in for each copy. Tomás can open that file in his editor to recover his edits.

The label also tells him which file is at fault. A Configuration error concerns `~/.claude.json`, where Claude Code saves global config options. Invalid JSON in a user, project or local settings file, such as `~/.claude/settings.json`, is reported as a Settings Error instead.